**`example.com` already does the work of a wildcard**

`example.com`, written plainly in `allowed_domains` or `blocked_domains`, matches that host along with all of its subdomains, `docs.example.com` among them. For this reason the `web_search` and `web_fetch` lists in Claude Managed Agents (beta header `managed-agents-2026-04-01`) have no need for wildcards, and the API rejects `*.example.com`. The following JSON config entry lets `web_fetch` reach the site and every subdomain under it:

```json
{ "name": "web_fetch", "allowed_domains": ["example.com"] }
```